Guidance on how Claude may be used at a particular university can come from the institution itself. Each organization with a Claude for Education partnership may set internal rules about usage of the product, so a user looking for direction should read their university's own policies covering Claude for Education.